The audit checklist in the seo-ai-visibility skill of Anthropic's Small Business plugin lists eight targets to fetch. Five are kinds of page: the homepage, each service or category page, location pages, contact and about pages, and recent blog or resource items. Three are files: `/robots.txt`, which holds crawler rules including those for AI crawlers; `/sitemap.xml`, which shows whether pages are discoverable at all; and `/llms.txt`. Location pages are included because, according to the checklist, local search depends on them existing and being distinct.